Follow-up questions to a genomics pipeline assistant must land on the container that holds the earlier results. The team's sketch hashes session IDs to containers and copies the environment key into each one, so that every container can fetch its own work.

Anthropic's `cma-sandboxes` Helm chart for self-hosted Claude Managed Agents (beta) already does this routing on Kubernetes. Its dispatcher polls the environment's work queue and assigns a dedicated pod to each session. All messages in a session then go to that session's sandbox, a behavior called session affinity.

The chart also avoids spreading the key around. The environment key is held by the dispatcher alone, and sandbox pods don't have it. Each pod runs under gVisor, sits behind the chart's network policies, and has a filesystem and resource limits of its own.